A server must already be running before the Request URL is saved in Slack, since Slack performs its verification of that URL at the moment of saving. That timing is why the steps cannot be done in an arbitrary sequence when connecting Slack to a Claude Managed Agent, an agent that Anthropic runs. The warning comes from the README of Slack × Claude Managed Agents, a quickstart in the anthropics/claude-quickstarts repository whose server runs with `bun run dev`.